Pulling the JSON result out of Claude's reply means finding the right content block and handling the case where it is missing. In Python, set a variable to `None`, walk through the response's content blocks, and stop at the first tool call carrying your tool's name. If the variable is still empty afterward, print a fallback message. The Claude Cookbook recipe on extracting structured JSON with tool use (April 3, 2024) does this for each tool, and the attribute it reads from the matching `tool_use` block is `content.input`.

```python
json_classification = None
for content in response.content:
    if content.type == "tool_use" and content.name == "print_classification":
        json_classification = content.input
        break

if json_classification:
    print(json.dumps(json_classification, indent=2))
else:
    print("No text classification found in the response.")
```